Version-aware adapters are recommended for code that reads diagnostic results, because field naming may differ between versions. Basic info may appear as `basicInfo` or `basicInfoEntries`, and supported features as `supportedFeatures` or `featureEntries`. Those two kinds of entries, together with the network diagnostic result, are what a typical final report of the Zoom Probe SDK includes, according to the probe-sdk skill of the partner-built Zoom plugin for Claude.